**Q: Claude was cleaning a build folder on my USB stick and Claude Code asked for approval, mentioning a "mounted drive path". When does that come up?**

That is the mounted drive prompt. It appears on macOS, Linux, and WSL when a recursive `rm` targets one of the mounted drive path shapes that Claude Code lists, such as `/mnt/c` or `/Volumes/USB/build`. Its reason reads `Dangerous rm operation on mounted drive path: <path>`.

A target ending in `/*` triggers the prompt even without the recursive flag. Claude Code reads this command as a removal of `/Volumes/USB/build`:

```bash
rm /Volumes/USB/build/*
```